A typo in a prompt, spotted just after thousands of requests went out as one Claude Message Batch (a set of Messages API requests processed asynchronously), is a good reason to call the job off. In Go, the batch ID alone is not enough for that call. The SDK expects a params struct after the ID, empty or not, and for cancellation that struct is `anthropic.MessageBatchCancelParams{}`, passed to `client.Messages.Batches.Cancel`:

```go
_, err := client.Messages.Batches.Cancel(ctx, batch.ID, anthropic.MessageBatchCancelParams{})
if err != nil {
    log.Fatal(err)
}
```